**Which status an MCP task gets when the tool returns `isError: true`**

A tool call run as an asynchronous task may end by returning a result flagged `isError: true`. The request still counts as having finished successfully, and the client finds that flagged result in the task's `result` field, the same place as any other output. The status for this case is `completed`, not `failed`. This is how the Model Context Protocol (MCP) Tasks Extension proposal SEP-2663 (created 2026-04-27) assigns it. As a Final SEP it is a historical record that omits changes made after finalization.